# Design note: a notebook for asking Claude about marked-up images

**Goal.** A tutor wants to send Claude annotated worksheets and tables from a Python notebook without describing in words where to look.

**Environment.** The setup mirrors the Claude Cookbook vision notebook of May 8, 2024. It installs two packages, `anthropic` (the Anthropic Python SDK) and `IPython`. `base64` encodes image files for the request, and `Image` displays each file so the tutor can check the markup before sending.

```python
%pip install anthropic IPython
```

```python
import base64
from anthropic import Anthropic
from IPython.display import Image

client = Anthropic()
MODEL_NAME = "claude-opus-5-5"

Image(filename="labeled_circle.png")
```

**Input mode A: the question is on the image.** This is visual prompting, where the picture carries its own prompt and the user message has no text block. It suits worksheets that already state a problem. In the Cookbook's recorded run, with the model name `claude-opus-5-5`, a circle labeled with a question was sent alone, and the reply worked out an area of 144π from a radius of 12.

**Input mode B: highlights on the image, question in text.** Here the tutor highlights specific parts of the picture, and a text block refers to them. The Cookbook tested this on a table with the prompt "What's the difference between these two numbers?" The reply picked out two net sales figures, $352,828 and $315,880, and returned $36,948.

**Choice rule.** Use mode A when the question is written on the image. Use mode B when the marks show where to look and the text says what to do with the marked items.